**I believed it was either-or: handle the raw fragments myself or use the SDK's finished tool input. Can one stream give me both?**

It can, because reacting to fragments and assembling them are separate concerns. With the Anthropic Python SDK, your loop acts on each piece of Claude's tool input as it arrives, while the accumulator helper builds the complete input:

```python
import anthropic

client = anthropic.Anthropic()

with client.messages.stream(
    model="claude-opus-5-6",
    max_tokens=65536,
    tools=[{
        "name": "make_file",
        "description": "Write text to a file",
        "eager_input_streaming": True,
        "input_schema": {
            "type": "object",
            "properties": {
                "filename": {"type": "string"},
                "lines_of_text": {"type": "array"},
            },
            "required": ["filename", "lines_of_text"],
        },
    }],
    messages=[{"role": "user", "content": "Write a long story to story.txt"}],
) as stream:
    for event in stream:
        if event.type == "input_json":
            print(event.partial_json, end="", flush=True)
    final_message = stream.get_final_message()

for block in final_message.content:
    if block.type == "tool_use":
        print(block.input)
```

Keep in mind that `eager_input_streaming` skips server-side validation, so the streamed input can be partial or invalid JSON.